On-demand compaction with a kept tail, known as keep-tail compaction, is a beta option on the Claude Messages API (header `compact-2026-09-04`) for long conversations. The older turns are condensed into a summary, and the last few turns are placed after that summary with their wording untouched. Those preserved turns travel back to Claude at full length on later requests. Each extra turn in the tail therefore reduces the room that the compaction frees.